A grant-writing assistant reuses the same long style guide in every request. After a trial move from Claude Opus 4.6 to Claude Opus 5.6, its developer's forecast overshoots the real cost of that repeated text. The forecast assumed one-tenth of the input price.

That fraction was right for Claude Opus 4.6, where a prompt caching read costs 10% of base input: $0.50 against $5 per million tokens. The rate differs by model:

- 5% on Claude Opus 5.6, Claude Opus 5.5, Claude Sonnet 5.6, and Claude Sonnet 5.5.
- 2.5% on Claude Fable 5.2, Claude Mythos 5.2, Claude Fable 5.1, and Claude Mythos 5.1.

For Claude Opus 5.6, 5% of the $4 input price is $0.20 per million tokens, half the $0.40 that the forecast produced. The fix is to look up the percentage per model.